A web developer new to the Model Context Protocol (MCP), Kwame is used to telling proxies whether a page may be stored for everyone or kept for one user. He wants the same control over the tool list his server returns, and he has started inventing a custom key for it.

No custom key is needed. In the MCP 2026-07-28 schema, `ListToolsResult` (the result of `tools/list`) has a required field named `cacheScope`, which indicates the intended scope of the cached response. It takes one of two values, analogous to HTTP `Cache-Control: public` versus `Cache-Control: private`.

`"public"` says the response has no user-specific data and MAY be served across authorization contexts. `"private"` limits reuse to the same authorization context, so a different access token requires a different cache. Kwame sets the duration separately, in milliseconds, with `ttlMs`.